**Color mode in the Claude Console**

The color mode is an appearance setting of the Claude Console, and each user can change it from inside their Console account. Changing it requires being logged in to that account first. Once signed in, the user opens the general settings page at platform.claude.com/settings/general, where the Appearance setting lists the available modes: System, Light, and Dark.